Shell access covers only part of replacing a Claude Enterprise MCP tunnel's certificate authority (CA). On the terminal side, you need OpenSSL 3, access to every install and, where `helm upgrade` is used, the recorded chart version and digest (a recovered digest also works). Reviewing **Certificates** and issuing a token under **Setup tokens** happen on the tunnel's page in claude.ai, reached through **Organization settings > Tunnels** at https://claude.ai/admin-settings/tunnels. That part falls to an Owner or Primary Owner.